**Last I looked, I assumed connecting an AG-UI front end to Claude Managed Agents meant writing my own glue for threads and streaming. Is that right?**

An AG-UI adapter for Claude Managed Agents exists, so check it before writing your own. The personal finance assistant quickstart uses it inside a CopilotKit chat, where it does two jobs. It maps every chat thread to a managed session, the server-side agent instance that holds the transcript and runs tools in a sandbox, and it streams replies token by token. The runnable app is `managed-agents/copilot-kit-ag-ui` in the `anthropics/claude-quickstarts` repository. Keep in mind that Claude Managed Agents is in beta.